A crossword publisher adds one line to its shared Claude client so that declined clue requests go to a backup model. Suddenly the cost preview, the weekly bulk run and the editor's live tool all break.

The line is the `fallbacks` field of server-side fallback (beta, Claude API, header `server-side-fallback-2026-07-01`), and each break has its own cause.

- Token counting doesn't accept `fallbacks`. The preview should count tokens with each model's ID.
- Batch processing doesn't accept `fallbacks` either, so the bulk run has to omit the field.
- The live tool's client already has client-side fallback middleware. Client-side and server-side fallback can't be combined, and the SDK raises an error. Requests with `fallbacks` must come from a client with no middleware.

The field belongs only on the live requests, sent from that middleware-free client.